**Picked Claude Opus 5.5, which I read supports keeping its thinking past a summary. So it's on automatically once I choose that model?**

Choosing a supported model isn't enough. Compaction and preserved thinking is in beta, limited to select Claude models, and requires the beta header `compact-2026-09-04`. Compaction means the API writes a summary that replaces older messages, and on models with preserved thinking the thinking in turns you keep after it can stay valid. The Python SDK takes the header through `betas`. Here `history` is your message list:

```python
import anthropic

client = anthropic.Anthropic()
summary = client.beta.messages.create(
    model="claude-opus-5-5",
    max_tokens=16000,
    betas=["compact-2026-09-04"],
    messages=history[:2],
    compaction={"type": "summarize"},
)
```

If you also set `thinking.block_binding.prefix_mismatch_behavior`, add `thinking-binding-controls-2026-08-01` as a second header.